The Claude for Outlook add-in stores three kinds of approval settings on the device and not with the user's account: the "Always allow mailbox search" switch, the "Always allow" choices made on approval cards, and the permission mode, such as "Ask before edits". They remain in force for whoever uses the add-in on that device next. A different Claude account or a different Microsoft 365 account makes no difference, and signing out leaves them in place.